**How the Triple Whale plugin grounds its answers**

The Triple Whale plugin for Claude ties its answers to the user's own data, according to its listing on claude.com. Every answer, the listing says, is grounded in the user's Triple Whale data and scoped in three ways: to the user's store, to their timezone and to their currency. The stated result is that Claude works from the same source of truth that the user's team already trusts.